An airline operations dashboard built in Java needs a weather summary for many cities. Its developer does not want to write the code that detects Claude's tool calls, executes them, and sends results back.

The Java SDK offers `BetaToolRunner`, the beta tool runner, which performs that cycle automatically. It comes from `client.beta().messages().toolRunner(...)`, which takes a `ToolRunnerCreateParams`. The first request goes in `initialMessageParams`, built with `MessageCreateParams.builder()`, and tools are registered there with `addTool`. The `maxIterations(10L)` call on the outer builder bounds the loop. An enhanced `for` statement then receives each `BetaMessage` response. In the code, `getWeather` is a tool defined with the SDK helpers.

```java
BetaToolRunner runner = client.beta()
    .messages()
    .toolRunner(ToolRunnerCreateParams.builder()
        .initialMessageParams(MessageCreateParams.builder()
            .model(Model.CLAUDE_OPUS_5_6)
            .maxTokens(1024)
            .addUserMessage("Give me a detailed weather report for every major US city.")
            .addTool(getWeather)
            .build())
        .maxIterations(10L)
        .build());

for (BetaMessage message : runner) {
    // Read each response message here.
}
```